No error appears, yet a Go client configured with a `bedrock.With...` option never falls back when Claude Fable 5.2 (`claude-fable-5-2`) refuses a request. One cause to check is where the refusal fallback middleware was registered. In the Claude Go SDK, `betafallback.BetaRefusalFallbackMiddleware` does nothing if it follows a `bedrock.With...` or `vertex.With...` option, or if it is passed on one call only. The fix is to give it to `anthropic.NewClient` before the option.

```go
client := anthropic.NewClient(
    // bedrock.With... or vertex.With... option placed here, too early
    option.WithMiddleware(betafallback.BetaRefusalFallbackMiddleware(...)), // silently inactive
)
```